A research lab uses an agent to maintain notes on a year-long experiment. At the end, the team wants to chart how those notes evolved month by month, and the developer planned to pull the whole edit history then.

That would be too late. In Claude Managed Agents memory stores (beta), which hold notes called memories across sessions, each change creates a memory version, and past versions might be deleted after 30 days. Keeping a longer history means exporting versions through the API, so a job that runs within that window suits the lab. Listing gives the versions, and retrieving each one adds its full `content`. In the Python SDK, with store `store`, memory `mem` and the lab's own `save` function:

```python
versions = client.beta.memory_stores.memory_versions.list(
    store.id, memory_id=mem.id
)
for v in versions:
    full = client.beta.memory_stores.memory_versions.retrieve(
        v.id, memory_store_id=store.id
    )
    save(full.id, full.content)
```